A title of at most 255 characters is mandatory and an estimate of 0.5 to 100 story points is optional for each work item in one Anthropic demo specification. The item also receives a generated key such as "CAN-123", and its status refers to a board column, with values like "todo", "in-progress" or "done". Five priority levels run Highest, High, Medium, Low, Lowest, and five types exist: Story, Bug, Task, Epic and Sub-task. These rules define the issue entity of the Canopy build plan in the archived repository riv2025-long-horizon-coding-agent-demo.